**Do I have to give Claude Tag an AWS access key so it can work in our account?**

No. With an AWS role connection in Claude Tag, Claude signs in to an IAM role in your AWS account using a short-lived identity token, then calls AWS with whatever permissions that role has. No access key is stored in Claude.

The token names two things: your organization, and the agent making the request. An agent is Claude's identity in one Slack channel. On the AWS side, the role's trust policy decides which of these tokens to accept. Your job is to create an identity provider and a role in AWS, write that trust policy, and connect the role in the Claude admin settings.